**It installed a package before anyone configured the network**

Rosa just set up Claude for her startup's Slack workspace. She hasn't allowed a single domain, yet Claude downloaded a charting library while handling its first request, and she expected a fresh setup to reach nothing.

This is the Claude Tag default. Sessions run on an environment, and each environment has a network access level. A new environment's level defaults to **Limited access**, so a fresh setup can reach a documented set of package registries and developer hosts before an admin has configured anything. The cloud environments documentation lists the covered hosts.

To narrow the default, Rosa pins an environment with a stricter level, such as **No access**. That setting is one of three allow layers that Agent Proxy, the sandbox's network boundary, checks. Allowed domain entries and a credential's allowed websites can still let a request through.